Two conditions make up the idle-break gate, the rule for leaving a Claude Managed Agents event stream loop. The first is a `session.status_terminated` event. The second is a `session.status_idle` event whose `stop_reason.type` is anything other than `requires_action`, the value that means the agent is waiting on the client. The second condition covers `budget_reached`, a pause at the session's spend cap. That pause is not terminal, but only a budget update resumes it, so the client breaks there unless it intends to change or remove the budget.